Picture two clusters on one Claude Enterprise MCP tunnel, where cluster A's certificate authority (CA) expires before cluster B's and both CA slots are taken. Cluster A is the install to remove. For any install being removed, hosts that were added to it go first. What follows depends on B's CA. When it can stay, re-adding A ends the job. When it must be replaced too, A returns only after that procedure's final step, since its new CA would otherwise use up the room that removing the install created.